**Helper script**

**Helper script** is a field on the **Connection** page of the Enterprise Admin Console, and it replaces the `apiKeyHelper` setting when an organization moves its Claude Code managed settings into the console. The field takes the path to a program. A shell command doesn't belong in it. Entering the path doesn't put the program on developers' machines, so the organization still has to install it on each computer.